**Calling tools in the MCP Inspector with realistic inputs**

The MCP Inspector lets a developer call any tool on an MCP server with chosen inputs, and those inputs should come from a real request. Pick something users would ask, such as a room for six people at 10 a.m., and send the inputs Claude would choose for it. Then check that the result gives Claude what it needs to answer the person who asked. Before calling any tool that changes data, point the MCP server at test data.